Viewing an agent's versions on Claude Platform on AWS, through `GET /v1/agents/{id}/versions`, uses the same IAM action as reading the agent at `GET /v1/agents/{id}`: `GetAgent`. Listing agents with `GET /v1/agents` is a separate permission named `ListAgents`. On the write side, making an agent with `POST /v1/agents` needs `CreateAgent`, changing it with `POST /v1/agents/{id}` needs `UpdateAgent`, and archiving it with `POST /v1/agents/{id}/archive` needs `ArchiveAgent`.